How far back in the Opus line can you go and still have Claude batch tool calls in a script? The lowest version listed for programmatic tool calling is Claude Opus 4.5. Above it come Claude Opus 4.6, 4.7, 4.8, 5, 5.5, and 5.6, for seven in total. The answer holds in the Messages API on each supported platform: Microsoft Foundry (hosted on Anthropic), Claude Models on Google Cloud (Anthropic managed), Claude Platform on AWS, and the Claude API.